Anthropic's `k12-lesson-differentiation` skill includes, in its English language arts reference, a default below-level profile for use when no diagnostic data is available. That condition means no ORF (oral reading fluency) scores, running records, phonics screener results or exit ticket data. In that case Claude is told to design for the most likely profile of a below-level student by grade band. The reference gives one profile for K–2, one for 3–5, and one that covers both 6–8 and 9–12.